During a design review for a travel agency's itinerary builder, one engineer raises a worry. If Claude can make slides, spreadsheets, Word files and PDFs, does it have to read four complete instruction manuals before it even knows what the traveler asked for? He proposes writing his own short summaries of each ability instead.

Agent Skills in the Claude API already work from short summaries. A Skill is packaged expertise for a task, and Skills follow a design called progressive disclosure. At the first level, Claude loads just each Skill's metadata at startup, meaning its name and description, to find out which Skills exist. The full instructions stay unloaded at that point. They arrive at the second level, once Claude determines that a Skill is relevant to the task.

The Skills API returns this same metadata, so the engineer can make the call himself in Python with `client.skills.list(source="anthropic")`.